Decoding the Entra token from inside a labeled AKS pod shows the same claims as a token from the managed identity path for Claude API Workload Identity Federation. The token comes from the `client_credentials` exchange of Entra Workload Identity. The managed identity's object ID appears twice, in `sub` and `oid`. Its client ID, the value of `AZURE_CLIENT_ID`, is in `azp`. The client ID of the app registration representing the Claude API audience is in `aud`, and the tenant ID is in `tid`. The version, `2.0`, is in `ver`, while `iss` reads `https://login.microsoftonline.com/<TENANT_ID>/v2.0`.